**How deep does the OAuth client secret sit? (Managed Agents, Ruby)**

When an OAuth credential for an MCP server is added to a Claude Managed Agents vault from Ruby, the client ID and the client secret end up at different depths. The ID is a direct key of the `refresh` hash inside `auth`. The secret is wrapped once more, together with `type: "client_secret_post"`, in a small hash that `refresh` holds under the name `token_endpoint_auth`.

```ruby
client.beta.vaults.credentials.create(
  vault.id,
  display_name: "Alice's Slack",
  auth: {
    type: "mcp_oauth",
    mcp_server_url: "https://mcp.slack.com/mcp",
    access_token: "xoxp-...",
    expires_at: "2026-04-15T00:00:00Z",
    refresh: {
      token_endpoint: "https://slack.com/api/oauth.v2.access",
      client_id: "1234567890.0987654321",
      scope: "channels:read chat:write",
      refresh_token: "xoxe-1-...",
      token_endpoint_auth: {type: "client_secret_post", client_secret: "abc123..."}
    }
  }
)
```